**Keeping an export script from deleting claude.ai data**

*I'm writing a script that copies claude.ai chats and files through the Compliance API. I'm nervous that a bug could remove something. Can I issue a key that reads but can't delete?*

Yes, because the two permissions are separate scopes. Create a Compliance Access Key with `read:compliance_user_data`, which retrieves claude.ai chats, files, and projects, and leave off `delete:compliance_user_data`, which is the scope used to delete them. A call that exceeds a key's scopes returns a 403 with a `Missing required scopes` message, and on the delete endpoints it lists the requirement as `Needed: [...]`. If you later build a cleanup tool, give its Compliance Access Key `delete:compliance_user_data`. The **Scopes** column on the claude.ai API settings page shows what each key holds.